**My state machine assumes the first idle event after the cap is crossed will say `budget_reached`. Safe assumption with async tools?**

Not safe. In a Claude Managed Agents (beta) session that has both a budget (a hard spend ceiling) and async tools, an idle event with `requires_action` can come before `budget_reached`. Once you send your confirmation or tool result, the session can return to `running` without making any model request, and only afterward go idle with `budget_reached`. A valid path is therefore idle with `requires_action`, then `running`, then idle with `budget_reached`. Have your state machine allow that sequence, and don't read the brief `running` status as proof that the model was called again or that the cap was lifted.